**Matter-level posture in the `demand-draft` skill**

The `demand-draft` skill belongs to the litigation-legal plugin in Anthropic's claude-for-legal repository. It turns a completed demand intake into a demand letter. Before its pre-draft gate (a checklist that runs ahead of any drafting), the skill tells Claude to confirm the *posture* for the matter: tone, response window, marking and signer. Claude reads the intake's `## Posture` section if there is one and asks the user if there is not. The skill treats demand-letter tone and terms as case-by-case. A posture that the intake missed is therefore captured at this step, and Claude is told not to fall back to a practice-level default.

The tone question offers three choices: measured, assertive or aggressive. The right one depends on the relationship, the amount and whether litigation is likely. The signer question offers four: the user, the client, the GC (general counsel), or instructed solicitor/counsel. The instruction for these questions is "Don't assume." If the matter file holds prior demand correspondence, Claude is to read it, because it establishes the register.

For the response window, the skill asks what is reasonable given the claim. It lists common figures: 14 days for payment demands, 30 days for cure and 7 days for cease-and-desist. It adds that the contract or protocol may set the window.

The answers shape five parts of the letter: the verb choice that carries tone, the consequence language, the `Without prejudice` header or its absence, the signature block and the compliance deadline.